**Q: A colleague told me Anthropic's /sprint-planning skill wants a sprint boiled down to a single goal in one sentence. True?**

True. Among the tips in the `/sprint-planning` skill, which belongs to the product-management plugin in anthropics/knowledge-work-plugins, is "One clear sprint goal". The reasoning given is direct: "If you can't state it in one sentence, the sprint is unfocused." The skill's sprint plan template reflects the same idea, since its header has a Sprint Goal line with the placeholder "[One clear sentence about what success looks like]". A goal that needs several sentences is, by the skill's test, a sign that the sprint lacks focus.